A data engineer is watching a helper agent grind through a long command when she notices that it was given the wrong table name. She needs her correction read immediately, but she doesn't want to kill the command.

The send-now key in Claude Code, ctrl+enter, handles this since version 2.1.286. In a subagent's view, pressing it moves the subagent's running command to the background so that her message is read right away. She types the correction in that view and presses ctrl+enter.

The same release made a related change for skills. When a skill's own shell command is running, the send-now key moves that command to the background instead of ending it. In both cases, as of 2.1.286, ctrl+enter puts the running command in the background, whether it belongs to a subagent or to a skill.